**What does "thinking.type.enabled is not supported for this model" mean?**

*I swapped the model name in a working Claude API request and now get this 400:*

```text
"thinking.type.enabled" is not supported for this model. Use "thinking.type.adaptive" and "output_config.effort" to control thinking behavior.
```

This `invalid_request_error` tells you that the model you switched to has no extended thinking. Extended thinking is the deprecated setting for earlier models that pairs thinking type `"enabled"` with a fixed `budget_tokens` value, and your request still asks for it.

Adjusting the budget number won't help, since the model lacks the feature. Migrate the request as the message says: move from `budget_tokens` to adaptive thinking, with thinking type `"adaptive"`, and control thinking behavior through `output_config.effort`.